Before implementing a call such as `GET /qm/interactions`, a developer should look up the exact scopes on that operation's Zoom API Hub page. The reason is that each operation defines its own scope names, and these are frequently granular. This guidance for the Zoom Quality Management API comes from the notes in `quality-management.md`, the endpoint reference of the Zoom plugin in Anthropic's knowledge-work-plugins GitHub repository.